Every night at midnight, a news aggregator fires all of its article summaries at the Claude Messages API at once. Many come back as 429 errors with `error.details.error_code` set to `ramp_limit_exceeded`, and the script retries them immediately.

That code signals a ramp limit, which caps how fast an organization's token usage on a model can grow. Recovery goes like this:

1. Before retrying, wait at least as many seconds as the `retry-after` header says.
2. Keep traffic at a level where requests succeed.
3. Increase by no more than one step per minute. The step is the allowance above recent peak usage, and the error message usually states it.

The nightly job also needs reshaping. Scheduled and bulk jobs should begin at a low rate and spread their requests evenly, without sending the whole load in one go.